Automation that loops over every Bundle in a Claude Enterprise organization and updates its GitHub repositories needs to allow for exceptions. Part of the work may have to be done in claude.ai, because some Claude Tag Bundles accept changes only there. These are the Bundles that the Claude Tag API can't change. A Bundle is what can give Claude repository access wherever it is attached in Slack, and the API is in beta and unavailable outside Claude Enterprise.